**Did Armanino stop at the document request tool, or was more planned?**

More was underway. At the time of Anthropic's case study, Armanino's AI lab was already working on new features to support testing and documentation workflows. That work followed the accounting firm's first Claude-powered product, a tool for auditors to request documents from clients, which had reached live production. AJ Yawn, Armanino's Partner in Charge for Product and Innovation, framed the request tool as an opening step, saying, "This is really just the start for us."